Five of Anthropic's seven IAM roles in a customer-owned storage bucket on Amazon S3 (Enterprise Frontier Safeguards, in beta) have permissions that cover their prefixes in a nested location too. The five are `ingest`, `read`, `maintenance`, `media-erasure`, and `verify`. The lifecycle rules and the bucket policy extend to that location in the same way. Its parent prefix is `safeguards-data/`, so the counterpart of `slab/` is `safeguards-data/slab/`.